The `requires_action` stop reason restricts how a Claude Managed Agents session accepts `system.message`, the event that appends system context. A session idle in this state is blocked on `user.custom_tool_result` or `user.tool_confirmation`. During that wait, a `system.message` is accepted only when it trails a tool result event in the same request. Sent by itself or alongside a `user.message`, it is rejected until the pending tool events are resolved. Async tools add an exception: with them, it can also follow a `user.message` in the same request.